A teammate's row vanishing after a quiet spell does not mean that Claude Code instance was stopped; it was only hidden. Hiding happens 30 seconds after everything in the list has gone idle, and the row returns on that teammate's next turn or when it is messaged by name. With more than three idle teammates, the extra ones are folded into one line reading `N idle agents`, and pressing Enter unfolds it. This is how the agent panel behaves in Claude Code's experimental agent teams feature, where it shows in-process teammates under the prompt input.